**Worked Example: Reading Messages from the Zoom RTMS WebSocket**

Suppose a bot built from the Zoom plugin's RTMS sample (a partner-built Claude plugin in anthropics/knowledge-work-plugins) is already connected. RTMS carries a meeting's live media and events. The bot has opened `wss://rtms.zoom.us/ws` with the `ws` package, supplying `Authorization: Bearer <access token>` and `X-Zoom-Session-ID: <sessionID>`, and on open it sent `JSON.stringify({ type: 'subscribe', mediaTypes: ['audio', 'transcript', 'chat'] })`. Each message is then decoded from JSON and routed by its type:

```javascript
ws.on('message', (data) => {
  const message = JSON.parse(data);

  switch (message.type) {
    case 'audio':
      processAudioChunk(message.data);
      break;
    case 'transcript':
      console.log(message.data.text);
      break;
    case 'chat':
      console.log(message.data.message);
      break;
    case 'participant_joined':
      console.log(`${message.data.user_name} joined`);
      break;
    case 'participant_left':
      console.log(`${message.data.user_name} left`);
      break;
  }
});
```

Each type keeps its content in a different place. A transcript's words are in `message.data.text`, while a chat message's content is in `message.data.message`. Join and leave events name the person in `message.data.user_name`. An audio chunk is handed over whole, as `message.data`, to `processAudioChunk`, a stub for work such as transcription or analysis.

The handler does not cover every event in the plugin's RTMS table. That table, whose events come over the RTMS WebSocket and differ from webhooks, lists `participant_joined`, `participant_left`, `audio` (a raw PCM stream) and `transcript` (live transcription), all handled above. It also lists `active_speaker_change`, which gives current speaker info, and `video`, which gives raw frames; neither has a case in this quick overview. The fuller implementation is in `rtms/examples/rtms-bot.md`.